`results.jsonl`, `traces/<id>_rep<k>.json`, `errors.jsonl` and directories named `baseline` or `v<N>` form the contract that an eval runner in the Claude API skill's workflow must satisfy. The contract matters most when neither `node` nor `bun` is installed, as is common in Python-only projects, because `runner-scaffold.mjs` cannot run there. The user is not asked to install a runtime. The runner is written in the project's own language against this contract and the field reference `shared/evals/report/SCHEMA.md`.